`inference.model_id_overrides` is a map, on a self-hosted Claude Managed Agents server, from a model ID to the exact ID that the inference provider expects. It applies only to the `bedrock`, `vertex`, and `foundry` providers. With `foundry`, the ID on the right is a deployment name. The setting has no default and is file only, so it goes in the YAML settings file and has no environment variable. An entry of the map, with placeholders, looks like this:

```yaml
<model ID>: "<exact provider ID>"
```